**`OTEL_EXPORTER_OTLP_ENDPOINT` in Claude Desktop's embedded sessions**

`OTEL_EXPORTER_OTLP_ENDPOINT` decides where telemetry goes in the embedded Claude Code sessions that Claude Desktop launches with a Claude apps gateway: the CLI sends its exports to the configured endpoint. The gateway session token is attached to those exports only when the endpoint points at the gateway itself. Sessions signed in through `/login` differ, since they export to the gateway unless a policy names a collector.